**Audit-first ordering in an eval-driven Claude cost search**

Audit-first ordering means that a team lowering the cost of a Claude app reviews its existing prompt and request configuration before it compares model tiers and effort settings on its eval. Dated prompt content and legacy request parameters would otherwise corrupt each comparison that follows. The review is inexpensive and happens a single time, yet it removes noise from all later steps. Any measurement that the team plans to keep should be taken after the audit is finished.